**Which version format to choose when publishing an MCP server**

Any format is supported for the version string in a Model Context Protocol (MCP) server's `server.json`, so values like `v1.0` or `2025-06-18` are allowed. Only strings that look like version ranges, for example `1.x` or `>=1.2.3`, are off limits in the MCP Registry (preview). Among the permitted choices, the one that the registry recommends is semantic versioning, described at https://semver.org/.